**Java builders supply the one-value `type` themselves**

Building a beta Managed Agents text block with Claude Java SDK v3 needs only the text, because the builder sets the required single-value `type` as a `JsonValue`:

```java
// Before
BetaManagedAgentsTextBlock.builder()
    .type(BetaManagedAgentsTextBlock.Type.TEXT)
    .text("Hello Claude!")
    .build();

// After
BetaManagedAgentsTextBlock.builder().text("Hello Claude!").build();
```

The enum `BetaManagedAgentsTextBlock.Type` is gone in this release, the first on API version `2026-10-21`. Look for similar calls to remove on classes in `sessions`, `agents`, `vaults`, `environments`, `deployments`, `deploymentruns`, `dreams`, `memorystores`, and `userprofiles`, all within `com.anthropic.models.beta`.